**Q: I copied my "add credential" call, swapped `New` for `Update`, and kept `vault.ID` as the argument. Is that how you rotate a Managed Agents vault credential in Go?**

The IDs trade places on update. When you add a credential to a vault (the Claude Managed Agents store for MCP server credentials), `client.Beta.Vaults.Credentials.New` takes the vault ID positionally. `client.Beta.Vaults.Credentials.Update` takes the credential ID positionally, and the vault ID moves into the params as `VaultID`:

```go
_, err = client.Beta.Vaults.Credentials.Update(ctx, credential.ID, anthropic.BetaVaultCredentialUpdateParams{
    VaultID: vault.ID,
    Auth: anthropic.BetaVaultCredentialUpdateParamsAuthUnion{
        OfMCPOAuth: &anthropic.BetaManagedAgentsMCPOAuthUpdateParams{
            AccessToken: anthropic.String("xoxp-new-..."),
        },
    },
})
if err != nil {
    panic(err)
}
```

The types change as well: updates use `BetaVaultCredentialUpdateParams` and `BetaVaultCredentialUpdateParamsAuthUnion`. A typical moment for this beta call is after a token refresh.